**Writing a troubleshooting guide for a greenhouse app**

A developer of a greenhouse-monitoring app is drafting notes for the support team. The draft says that status 400 from a file call means "wrong format," but the logs show many 400s where the format was fine.

On Claude Platform's Files API, 400 covers five common failures:

- The file type doesn't match the content block type, such as an image file in a `document` block.
- The app tried to download a file it had uploaded.
- The file is larger than the context window.
- The file name is invalid.
- The organization has reached its 1 TB storage limit.

Two other common errors have their own codes: 404 for a `file_id` that doesn't exist or isn't accessible, and 413 for a file over 500 MB. The guide needs five entries under 400, and the app should log the error's `message` along with the status.